**Fast mode sounds like the obvious fix for our slow support bot. Any reason not to just switch it on?**

Price it first. Fast mode is one of the Claude API's paid latency levers, a lever being any change that might shorten the wait. Before you measure or adopt it, put two numbers side by side: what one task costs today, and what fast mode would add per task, taken from its current live page. Then check the result against your cost limit. With no limit set, the default is no extra cost, so fast mode counts only if savings elsewhere, such as fewer output tokens, bring the measured total per task back to today's cost or lower while quality holds on your eval.